An engineer maintains a C# research assistant for a market analysis firm. He wants to try a Claude API capability that is still in beta, but the types it needs do not turn up in the namespace his working code imports.

In the Anthropic C# SDK, a beta feature means anything behind an `anthropic-beta` header, and all such features use a separate client path and namespace:

| | Call | Namespace |
|---|---|---|
| Non-beta | `client.Messages.Create` | `Anthropic.Models.Messages` |
| Beta | `client.Beta.Messages.Create` | `Anthropic.Models.Beta.Messages` |

He changes the import to `using Anthropic.Models.Beta.Messages;` and the call to `client.Beta.Messages.Create`. The request keeps the same overall shape, with `Model`, `MaxTokens` and `Messages` set on a `MessageCreateParams` object. Both namespaces define a type with that name, so the one he uses has to match the client path being called.